The credential set for a Claude Managed Agents self-hosted sandbox, an environment whose tools run on your own infrastructure, has three members. `ANTHROPIC_ENVIRONMENT_KEY` opens the work queue of one environment. `ANTHROPIC_WEBHOOK_SIGNING_KEY` verifies webhook signatures and matters only to setups that use webhook-driven wake. The work-item `secret`, also known as `ANTHROPIC_WORK_SECRET`, belongs to a single session and arrives on the work item that a worker claims. Console-generated environment keys do not work on Claude Platform on AWS or on Claude Models on Google Cloud (Anthropic managed), where the worker authenticates by other means.